**Letter to a new teammate about prompting Claude Mythos 5**

Welcome to the team. You mentioned that you last worked with older Claude models, so a few habits will need updating before you write for Claude Mythos 5.

Start with thinking, the reasoning a model does while working out its answer. You may remember extended thinking, where you set `budget_tokens` by hand. That manual mode belongs to earlier models. Claude Mythos 5 uses adaptive thinking instead: the model judges how much thought a request deserves, and you steer that judgment with the effort parameter. If you leave effort unset on the Claude API, Claude Mythos 5 runs at `high`.

Adaptive thinking on Claude Mythos 5 is always on. The same holds for Claude Fable 5.2, Claude Opus 5.6 and Claude Sonnet 5.6. Claude Haiku 5.5 is the one to read carefully, because Anthropic lists its thinking as "Adaptive" and leaves off the words "always on". Please don't copy an assumption about Claude Mythos 5 into code for Haiku 5.5 without checking.

Next, input. You can send Claude Mythos 5 text and images, so a screenshot of an alert dashboard can go in beside the log lines. What comes back is text only.

Last, size. The context window holds 1M tokens, but your sense of how much text that is may be out of date. Models before Claude Opus 4.7 fit about 750k words into 1M tokens. Opus 4.7 introduced the current tokenizer, and on it 1M tokens comes to roughly 555k words, or about 2.5M Unicode characters. When you estimate whether a document set fits in Claude Mythos 5, use the 555k figure.